A QA agent might need the Playwright MCP, and a data analysis agent might need BigQuery. Anthropic uses these examples to show that agents must have access to every tool their job requires. The jobs themselves are settled at project kickoff, in chats between the humans and the agents, after which an agent might spin up others so that tasks reach agents with suitable memory and access. Anthropic lays out this process in its article "Building effective human-agent teams."